**Q: Am I right that restarting the gateway in the Agent SDK hosting cookbook's Kubernetes setup doesn't make it forget which pod serves which session?**

Yes. In the Kubernetes tier of the Claude Agent SDK hosting cookbook (anthropics/claude-cookbooks), the gateway, which is the service that routes client requests to per-session agent pods, keeps its session-to-pod-IP mapping in Redis. When a request arrives, the gateway looks up the session ID in Redis, finds the IP address of the pod handling that session, and sends the traffic there. Redis persists to disk, so those mappings survive gateway restarts.